A product manager at a fitness coaching company asks the developer where members will land once they hang up from a session, and the developer wonders which startup settings are mandatory at all. The site uses Client View from the Zoom Meeting SDK for Web, the full-page meeting driven by `ZoomMtg`.

One setting answers both questions. The only required option of `ZoomMtg.init()` is `leaveUrl`, a string URL that the user is redirected to after leaving the meeting. The example in the partner-built Zoom plugin's Client View skill (anthropics/knowledge-work-plugins) also sets `patchJsMedia: true`, which auto-applies media fixes, and ties `disableCORP`, which disables web isolation, to the page's isolation state:

```javascript
ZoomMtg.init({
  leaveUrl: '/meeting-ended',
  patchJsMedia: true,
  disableCORP: !window.crossOriginIsolated,
  success: () => console.log('SDK initialized'),
  error: (err) => console.error('Init failed:', err)
});
```